`text_editor_20250124`, declared under the name `str_replace_editor`, is a text editor tool version that Claude Opus 4.1 code may use and that Claude Opus 5.6 does not accept. Claude Opus 5.6 takes only `text_editor_20250728`, declared as `str_replace_based_edit_tool`. Remove any code that uses the `undo_edit` command as part of the same update. In Python:

```python
# Before
tools = [{"type": "text_editor_20250124", "name": "str_replace_editor"}]

# After
tools = [{"type": "text_editor_20250728", "name": "str_replace_based_edit_tool"}]
```